`outputFormat` (TypeScript) and `output_format` (Python) are the `query()` options that turn on structured outputs in the Claude Agent SDK. Each carries a JSON Schema describing the shape of data the agent should return. The developer defines the schema first and then passes it through the option that matches the language.

TypeScript, inside the argument to `query()`:

```typescript
options: {
  outputFormat: { type: "json_schema", schema: schema }
}
```

Python, as a keyword argument to `query()`:

```python
options=ClaudeAgentOptions(
    output_format={"type": "json_schema", "schema": schema}
)
```